A technical editor fact-checking a migration report finds a statement backed by a reference that leads nowhere, and she asks whether the statement must therefore be thrown out. An example from Anthropic's code-migration-kit-with-claude-code repository shows the two questions handled separately. In the toml 0.10.2 run, which migrated that Python library to TypeScript, inventory rows could point to rows of the migration's rulebook. The "skeptic round 1" audit found that the row for encoder.py:302 cited a rulebook row that did not exist. Its substantive claim, that the rulebook was silent on the matter, turned out to be true. The audit therefore logged the bad citation among its corrections to evidence quality while the row stayed confirmed, one of 20 out of 20 with none refuted.